Customer-managed encryption keys (CMEK) on Claude Platform cover the data that tools store at rest. The covered tools and features are web search, web fetch, code execution, bash, text editor, MCP connector (beta), structured outputs, advisor tool (beta), computer use, browser use, and context management (beta). For each of them, the stored tool data is encrypted with the customer's own key.